**Retuning the EDGAR analyst as a new version of the same agent**

To retune the analyst in the Archil EDGAR demo from anthropics/claude-quickstarts, change its agent file and rerun the apply step:

```sh
ant apply
```

The result is a new version of the existing agent. The `ant` CLI knows which agent to update because a lock file remembers the resources that the files were turned into. In your own project the README says to commit that lock file, while the quickstarts repository leaves it ignored because each reader makes separate resources. The lock file is `claude-lock.json`.